**Getting a session to take messages again after a 400 error at the cap**

You send a follow-up to a Claude Managed Agents (beta) session that uses async tools, and the API responds with a 400 error. Meanwhile an earlier message, accepted moments before, sits unread, and some scripts have been ended by the server. That combination is what the budget stop looks like. The accepted message can't move forward sooner than the point at which the budget is raised or removed, and it may wait beyond that.